**Walk me through the order, please. Do I start the session first and choose an environment afterward?**

The environment comes first. To try an MCP tunnel (Claude Platform's research preview for reaching private MCP servers) from the Claude Console, follow this sequence:

1. Go to the Sessions page, `platform.claude.com/sessions`, and click **Create session**.
2. Set up the agent and attach the tunneled server under **MCP servers**.
3. Select an environment.
4. Click **Create session** again to finish.

Watch the screen at step 3. The Console can show a warning that the environment you selected blocks MCP servers. If it does, look up the guidance titled "Use the tunnel in an agent."